`code_execution_20250825` extends the Claude API's code execution server tool with Bash and file operations, beyond the legacy `code_execution_20250522`, which supports only Python. Two later versions are capability-keyed, meaning new and old are both current and you choose by need: `code_execution_20260120` adds programmatic tool calling from within the sandbox, and `code_execution_20260521` discloses the per-cell time limit in the tool description.